**Blocking browser pages from a channel's local port**

Any web page open on the machine can reach the HTTP port of a local Claude Code channel, the MCP server that forwards events to Claude. Such traffic leaves traces: browsers send `Origin` with POSTs and cross-site reads, and DNS rebinding leaves a non-local `Host`. The `webhook.ts` sample (TypeScript) answers 403 in either case, accepting only `localhost` or `127.0.0.1` as the host and refusing anything that carries `Origin`. Team and Enterprise organizations must explicitly turn on this research preview.

```ts
const local = /^(localhost|127\.0\.0\.1)(:\d+)?$/i.test(req.headers.get('host') ?? '')
if (!local || req.headers.has('origin')) return new Response('forbidden', { status: 403 })
```